The 400 error `tool_choice: type "tool" and "any" are not supported for this model.` can appear after an app moves to Claude Opus 5.6 from Claude Sonnet 5 or from Claude Opus 4.1, 4.5, 4.6, 4.7, 4.8 or 5. Token counting requests are rejected in the same way as message requests. The cause is a `tool_choice` value that compels a tool call, known as forced tool use, which Claude Opus 5.6 doesn't accept.